**We call Claude through Google Cloud. Is cache diagnostics limited to Anthropic's own API?**

It is not limited to that. Cache diagnostics, which compares consecutive requests to show where a prompt prefix diverged and broke prompt caching, is available on two platforms:

- the Claude API
- Claude Models on Google Cloud (Anthropic managed)

Its status is stable on both. Note the exact name of the second one: the support is for the Anthropic managed offering on Google Cloud, so confirm that this is the one you use. The model also has to be one that the feature supports, such as `claude-opus-5-6`, `claude-sonnet-5-6`, or `claude-haiku-5-5`.